**prefetch and fasterq-dump**

`prefetch` and `fasterq-dump` are the two commands that the nextflow-development skill's GEO/SRA reference (bio-research plugin, anthropics/knowledge-work-plugins) uses to download a sequencing run directly from SRA. They run in that order inside the `sra_tools` conda environment, and each takes the run accession as its argument. For run SRR6357070, with output directed to `./fastq` through the `-O` option:

```bash
conda run -n sra_tools prefetch SRR6357070
conda run -n sra_tools fasterq-dump SRR6357070 -O ./fastq
```

This route applies when downloading from ENA fails.